**Am I right that the Compliance API lets me look up details about a file from a chat without pulling down the whole file?**

Yes. The Get file metadata endpoint in Anthropic's Compliance API does exactly that for a file referenced in chat messages:

```
GET /v1/compliance/apps/chats/files/{claude_file_id}
```

It retrieves the file's metadata and leaves the content undownloaded. The `{claude_file_id}` segment identifies the file. When you do want the bytes, call the sibling `/content` endpoint, which is the same path with `/content` added to the end:

```
GET /v1/compliance/apps/chats/files/{claude_file_id}/content
```